The portfolio-rebalance-review skill in Anthropic's Claude for Financial Advisors plugin folds the results of Step 2b (Portfolio Analytics) into the drift analysis's Risk & Scenario Analysis section. They go in as three reads: Volatility & risk drivers, Stress test impact, and Allocation vs. closest model. Each can be omitted independently, so a read that didn't come back is left out on its own and the other two remain.